The Zoho Books connector, as described by the month-end-prep skill in Anthropic's Small Business plugin, holds these records: invoices, estimates, sales orders and customer payments; expenses and purchase orders; bank and cash accounts with their balances and an uncategorised count; and contacts, meaning customers and vendors, with a 1099 flag. It also holds the chart of accounts with balances, read through `list_chart_of_accounts` with `showbalance`, and the organisation record, which gives the country, the currency and the fiscal year start.